**Do tools added partway through a conversation support async calls, or only those in my first request?**

Both do. Async tools on the Claude Messages API support mid-conversation tool changes: a custom tool defined by a `tool_addition` block can have async calls, which you answer with `status: "running"` and complete later. Withdrawing a tool doesn't strand its work either, because a call still accepts late results after a `tool_removal` block removes its tool.

The wait tool, which Claude calls to pause until a result arrives, is the one to be careful with. In any request that contains a running result or a late result, it must be available after the last message. If it isn't, the request returns a 400 error.